**Matching a task's shape to a delegation pattern**

Several sources to search or separate files to analyze can be handled simultaneously and merged afterward, which Claude Managed Agents (beta) users call parallelization. Work needing a security agent or a documentation agent, each with its own prompt and tools, calls for specialization. A few hard subtasks that warrant a more capable agent or an advisor model call for escalation, though Amazon Bedrock has no advisor models. All three are patterns of multiagent coordination, which pays off most on complex jobs crossing many surfaces or divisible into well-scoped parts.